**Runbook: giving a role view-only access to telemetry destinations**

Use this procedure on Claude Platform on AWS when a role should inspect telemetry destinations without changing them. All routes below start at `/v1/organizations/telemetry_destinations`, and all IAM actions carry the `aws-external-anthropic` prefix.

1. **Separate reads from writes.** The reads are `ListAccountTelemetryDestinations` (`GET` on the collection), `GetAccountTelemetryDestination` (`GET /{id}`), and `ListAccountTelemetryDestinationWorkspaces` (`GET /{id}/workspaces`). The destination-level writes are `CreateAccountTelemetryDestination` (`POST` on the collection), `UpdateAccountTelemetryDestination` (`POST /{id}`), `DeleteAccountTelemetryDestination` (`DELETE /{id}`), and `TestAccountTelemetryDestination` (`POST /{id}/test`). Two more writes add and remove workspaces.

2. **Allow the three reads** with `Resource: "*"`, because they are account-scoped.

3. **Deny the six writes by name.** A deny on `Create*`, `Update*`, or `Delete*` leaves adding and removing workspaces allowed, so wildcards on those verbs are not enough.

```json
{
  "Effect": "Deny",
  "Action": [
    "aws-external-anthropic:CreateAccountTelemetryDestination",
    "aws-external-anthropic:UpdateAccountTelemetryDestination",
    "aws-external-anthropic:DeleteAccountTelemetryDestination",
    "aws-external-anthropic:TestAccountTelemetryDestination",
    "aws-external-anthropic:AddTelemetryDestinationWorkspace",
    "aws-external-anthropic:RemoveTelemetryDestinationWorkspace"
  ],
  "Resource": "*"
}
```

4. **Know where the activity is classified.** AWS CloudTrail sorts actions into Data events (data plane) and Management events (control plane). Telemetry destination actions are Management events, since they are organization-scoped control-plane operations. Workspace, external key, compliance, and rate limit increase request actions share that class for the same reason. Vault and webhook actions are Management events on different grounds: they hold vault credentials and webhook signing secrets, and they benefit from default-on audit logging.